**User typed something while my tool was running. Bundle it with the result?**

*Chat app in Go on the Claude API, with programmatic tool calling (code execution invokes my `lookup_order` tool via `AllowedCallers`). Lookups are slow, people keep typing, and I'd like to save a round trip by sending their new text alongside the tool output.*

Don't merge them. The user message that answers a pending programmatic call must hold only `tool_result` blocks. A text block beside them breaks that rule, and so does any other block type. Keep the queued text out of that message and build it from the tool results alone.

The pending call itself arrives as a `ToolUseBlock`. The request that answers it must also pass the container id as `anthropic.MessageCreateParamsContainerUnion{OfString: anthropic.String(id)}`; without the id, the API rejects the request.